# A first-day conversation about the claude-api skill in Claude Code

**Tomás:** I opened our Go service in Claude Code. What do I install so Claude has current Claude API reference material?

**Ingrid:** Nothing. That material comes from the `claude-api` skill, an Agent Skill that ships bundled with Claude Code. It activates automatically when a project imports an Anthropic SDK or when you ask for help building something with the Claude API. Typing `/claude-api` invokes it directly.

**Tomás:** How does it know we write Go?

**Ingrid:** It examines project files. A `go.mod` points to Go, a `tsconfig.json` to TypeScript and a `requirements.txt` to Python, and it loads the matching documentation. Our dashboard repository mixes languages, so there Claude asks which one applies.

**Tomás:** Is Go covered as fully as Python?

**Ingrid:** Yes. Python, TypeScript, C#, Go, Java, PHP and Ruby all have the same three things: the Messages API SDK, the tool runner in beta, and Claude Managed Agents in beta, which is the Anthropic-hosted surface for stateful agents. cURL is the exception. It has the Messages API and beta Managed Agents, but the tool runner doesn't apply to it.

**Tomás:** And the Rust prototype?

**Ingrid:** Rust is unsupported, as are Swift and C++. The skill supplies cURL/raw HTTP examples for those.

**Tomás:** My first ticket is a model upgrade.

**Ingrid:** Then use the `migrate` subcommand and describe the job in ordinary words:

```text
/claude-api migrate this project to the latest Claude Opus model
```

It moves the codebase to the newer Claude model, and while it edits it tells you what it is changing and why.